Running the latest OTLP HTTP exporter with the Anthropic TypeScript SDK means moving off `@opentelemetry/sdk-trace-node`. Swap it for `@opentelemetry/api`, `@opentelemetry/sdk-trace`, `@opentelemetry/context-async-hooks` and `@opentelemetry/core`. The swap is needed because exporter versions from 0.300.0 require an `@opentelemetry/api` newer than the Node package permits, and the mismatch surfaces at import as "Named export 'SeverityNumber' not found". A project that prefers to stay on the Node package can pin an older `@opentelemetry/exporter-trace-otlp-http` instead:

```bash
npm install @opentelemetry/exporter-trace-otlp-http@"<0.300"
```